Pre-upgrade configuration files for self-hosted Claude Managed Agents can hand back access that was removed later, so make four updates to them before a rollback:

- Replace `auth.issuers`, the sign-in issuers, with its current value. Otherwise one person might pass as another.
- Remove access that the new files don't allow, such as a group's role or an allowed host.
- Update each credential replaced during or after the upgrade.
- Turn on the egress gateway if you turned it on after the upgrade. Otherwise sandboxes regain their earlier network access.